**Spend limit increase request and the `pending` status**

A spend limit increase request is created when a Claude Enterprise member clicks "request more usage" in claude.ai. The Claude Enterprise Admin API (public beta, Enterprise plans with usage credits enabled) can't create these requests. While a request has the status `pending`, it awaits admin action and normally carries a live `spend_summary`, which shows the member's current effective limit and period-to-date spend to inform the decision. `spend_summary` may be null if it couldn't be computed, so clients need to handle that case.